Sophie Cornay, Business Unit Manager of the AI Lab at Qonto, a company on which more than 600,000 businesses run their banking and bookkeeping, treats customer trust as the precondition for getting value from AI agents. Quoted in Anthropic's case study on how Qonto uses Claude, she said: "Users need to trust your agent. Otherwise they don't delegate, and the value is when they start delegating." The agents in question are built into the Qonto app and handle financial admin such as preparing transfers and drafting invoices.